**Noticing that a result never arrived**

An operations engineer named Daniel logs every outcome of a long-running agent process to a database. Occasionally he suspects an outcome is missing, but nothing in his log proves it.

With the TypeScript Agent SDK v0.3.268 or later, each `SDKResultMessage` can carry `result_index`, its position in the run's delivery order. Numbering starts at 0 and spans every result the process writes, whether the result is a success or one of the error subtypes. If writing a result fails, that result still uses up its number. A jump from 4 to 6 therefore means result 5 was lost.

```typescript
let expected = 0;
// inside the loop over query() messages
if (message.type === "result" && message.result_index !== undefined) {
  if (message.result_index > expected) console.warn("A result was lost");
  expected = message.result_index + 1;
}
```

Daniel can store `result_index` with each row and look for gaps afterwards.